**`--ca-dir=/data/own-ca`: using your own CA on Docker Compose**

`--ca-dir=/data/own-ca` points the setup component of a Claude Enterprise MCP tunnel at a certificate authority (CA) that you created. First, add the CA to the tunnel with an Owner. Next, replace the `--register-ca` line in `docker-compose.yaml`:

```yaml
      - --ca-dir=/data/own-ca
```

From the deployment directory, copy the files and run setup:

```bash
sudo install -d -m 0700 -o 65532 -g 65532 data/own-ca &&
  sudo install -m 0400 -o 65532 -g 65532 /path/to/ca.crt /path/to/ca.key data/own-ca/ &&
  docker compose run --rm -T setup
```

Afterward, move the original `ca.key` to your secrets manager. Setup reads the copy in `data/own-ca`, so keep it.